**Q: I'm new to building with Claude. Is there a worked example of a support bot that can actually do things, like look up an order, rather than just chat?**

Yes. The Claude Cookbook has a recipe titled "Creating a customer service agent with client-side tools," published April 3, 2024. It builds a customer service chatbot in Python on the Claude API. The bot handles three jobs for a customer: looking up customer information, retrieving the details of an order, and cancelling an order on the customer's behalf.

Each job maps to one client-side tool, meaning a tool whose code runs in your own program: `get_customer_info`, `get_order_details` and `cancel_order`. Sample queries in the recipe include "Can you tell me the email address for customer C1?" and "Please cancel order O1 for me."